**Where did `enable_zoom` go?**

*My old computer use config has an `enable_zoom` flag. I'm moving to `computer_toolset_20260801` and still want Claude to read tiny labels, so I keep the flag, right?*

Delete it. The `computer_toolset_20260801` entry rejects `enable_zoom`, and a Claude API request that includes it returns an `invalid_request_error`.

You lose nothing by removing it. In this toolset, `zoom` is a member tool, one of the 17 actions that the entry provides, and it is enabled by default. It captures one region of the display at full resolution. Control over it now sits in `configs`, which you need only when you want zoom switched off, for example because your environment can't produce zoom images:

```json
{
  "type": "computer_toolset_20260801",
  "configs": {
    "zoom": { "enabled": false }
  }
}
```